**Private channels and Claude Tag**

A private Slack channel is readable by Claude Tag (Claude in Slack) only from inside it. Inviting Claude to the channel lets it work there, but the invitation does not make the channel's messages readable elsewhere. Claude can't read them from another channel, and it can't read them from a DM either. Any question about a private channel has to be asked in that private channel.